Mateus maintains an inventory tool that is pinned to an older release of its validation library. The library can check data, but it cannot describe its schemas as JSON Schema, and he wants Claude's replies checked against those schemas.

In the Anthropic TypeScript SDK, the beta helper `betaStandardSchemaOutputFormat(schema, options?)` uses a Standard Schema in two ways. It derives the JSON schema sent to the API from the `~standard.jsonSchema` interface (Standard JSON Schema), and it validates and parses the response with the synchronous `~standard.validate`. When a library or version lacks `~standard.jsonSchema`, Mateus supplies the JSON schema himself through the `jsonSchema?: Record<string, unknown>` option:

```ts
const format = betaStandardSchemaOutputFormat(schema, {
  jsonSchema: {
    type: 'object',
    properties: { sku: { type: 'string' } },
    required: ['sku'],
  },
});
```

He passes `format` in `output_config` to `client.beta.messages.parse()`.